**Q: Can I count on every Claude Tag reply mode working in every Slack channel? I'm planning a bulk rollout.**

No. In the Claude Tag API, which is in beta and limited to Claude Enterprise organizations, `reply_mode` controls how Claude takes part in a Slack channel, and two of its four modes have availability limits.

The `always_awake` mode, in which Claude doesn't stop reading the channel on its own, might not be available in a given channel. The `thread` mode, which starts a session in a thread under each new top-level message from a workspace member, might not be available to your organization at all.

Sending either mode to a channel where it isn't available returns `400`, unless the channel already stores that mode. Your rollout should handle that response per channel.